**Thinking blocks while thinking is off in the Claude API**

Thinking blocks can come back from the Claude API even when thinking is turned off. Under one `thinking.type` setting, those blocks hold whatever short progress updates the model writes between its tool calls. That setting, which turns thinking off and returns the between-call updates as thinking blocks, is thinking type 'between_tools'.